The job ID is the only thing that a progress update repeats from earlier results in async tools on the Claude Messages API. A progress update is a later `tool_result` that keeps `status: "running"` for a slow call. The rest of its `content` is output that has not been sent before, along with a statement that the work is still running. In `Job 12: 120 of 228 tests done so far. FAILED test_login`, the repeated part is `Job 12`, and "so far" shows that the run continues.